**ABC Legal and Claude Managed Agents**

ABC Legal changed how its organization adopts AI by using Claude Managed Agents. According to the Claude Resources page, the organization moved from scattered experiments to a governed fleet of specialized agents. The story is listed under the Law heading with the title "How ABC Legal turned every employee into a builder with Claude Managed Agents."